**`/remote-control` in Claude Code 2.1.347**

`/remote-control <message>` changed in Claude Code 2.1.347: it turns Remote Control on and sends the message to Claude. Naming the session is the job of `/rename`. The same release made `/remote-control off` turn Remote Control off.

```
/remote-control <message>
/remote-control off
/rename
```

In order, these lines start Remote Control with a message, stop it, and name the session.